Live match captions for an amateur football league need to appear seconds after each play. The developer wants Claude Sonnet 5.5 to start writing without reasoning first, tries the obvious switch of setting the thinking type to `"disabled"`, and gets a 400 error.

That value is rejected on Claude Sonnet 5.5. The model runs adaptive thinking by default, meaning it decides for itself how much to think. The way to turn off the up-front thinking is its lowest setting:

```
thinking: {type: "between_tools"}
```

One condition comes with it: effort, the parameter that controls thinking depth, latency, and cost, has to be `high` or below. The Claude API default for Claude Sonnet 5.5 is `high`, so a caption request that leaves effort alone already qualifies. A request set above `high` needs its effort lowered first.